`rating` gives a control's result in Security posture data from Claude Platform's Compliance API. It is derived from `status`, the field that states the reason. A rating of `passed` therefore does not guarantee that the recommended value is met. In this excerpt directory sync is off although "On" is recommended:

```json
{
  "id": "directory_sync_enabled",
  "status": "failed_check_accepted_risk",
  "rating": "passed",
  "current_value": "Off",
  "desired_state": "On"
}
```